**Why a developer's claude.ai skill is missing from a session**

A developer enables a skill or plugin on their claude.ai account, starts a Claude Code cloud session in the company's self-hosted environment, and can't find it. Check where the runner, the process that starts sessions on your hosts, sends model requests. When the provider is Amazon Bedrock or Google Cloud's Agent Platform, sessions don't fetch account skills or account plugins. Team and Enterprise organizations using the self-hosted environments public beta should expect this gap on either provider.